A contracts team's stance on liability caps, indemnity scope, IP ownership, data protection, termination, auto-renewal and price escalation, together with the fallback for each of them, needs a place in the team's configuration. Anthropic's Commercial Counsel plugin, found under commercial-legal in the claude-for-legal GitHub repository, keeps these substantive terms in the practice profile group named Playbook positions, one of the groups that `/commercial-legal:customize` lists for editing.